A 650k-word manuscript collection would come in under 1M tokens on older Claude models, which fit about 750k words in that amount. It would likely not fit the 1M-token window of Claude Opus 5, where the rough equivalent is 555k words or 2.5M Unicode characters. The difference comes from the current tokenizer, which was introduced with Claude Opus 4.7.